**No settings link in Claude's setup reply in Slack**

A person who mentions `@Claude` in an unpaired Slack workspace may be told to ask a Slack workspace admin to run `@Claude connect`, with no link to settings, while a colleague saw a version with a link to set it up. The difference comes from the sender's role: people who aren't Slack workspace admins don't get the link. Both are forms of one Claude Tag message, "This workspace isn't set up for Claude Tag yet," which adapts to the sender.